**Q: Code Review passed over an obvious type error in my pull request. Is it getting worse at finding things?**

It skipped that on purpose. Claude Code 2.1.353 (December 18, 2026) changed Code Review to stop looking for errors that your compiler or type checker would catch. The aim was to focus its comments on bugs that show up when the code runs.

In practice, this splits the work between your tools. A type mismatch or a compile error is left to the compiler or type checker, while Code Review comments on runtime bugs. Keep running those tools, because a review with no comments from Code Review doesn't tell you that the code compiles or type-checks.